**Experienced SRE, short on time. Is Notebook 02 of the cookbook's agent SDK series the one for ops work?**

Yes. Notebook 02, the Observability Agent (published September 12, 2025), is the Claude Cookbook tutorial aimed at monitoring and incidents. Its lessons are external system integration via MCP (Model Context Protocol) servers, real-time monitoring and incident response, production workflow automation, and scalable agent deployment patterns.

It is written in Python with the `claude_agent_sdk` package. The examples connect first to the Git MCP server and then to the GitHub MCP server, and they include a CI health analysis of facebook/react written for an on-call engineer. SDK fundamentals are in Notebook 00, and subagents and hooks in Notebook 01.